**"Claude Models on Google Cloud (Anthropic managed)": who runs it, who controls access, who bills me?**

Anthropic runs it, and Google Cloud services cover the other two. The offering launched on October 22, 2026 as the Claude API operated by Anthropic and reached through your own Google Cloud project.

- **Operator:** Anthropic.
- **Access control:** Google Cloud IAM.
- **Billing:** Google Cloud Marketplace.

To decide who on your team may use it, you work in Google Cloud IAM, and to see what you are charged, you look to Google Cloud Marketplace. Keep the parenthetical in the name when you look up feature availability, because Claude Models on Google Cloud (Google managed) is listed as a separate platform.